**What does Anthropic send to find out whether my Inference hooks server has recovered after a breaker trip? A file frame?**

No, only a prompt. Once the circuit breaker in Claude Enterprise's Inference hooks has tripped, its recovery checks contact your AI security server with a prompt and never with a file frame. **Test connection** behaves the same way, sending just a test prompt.

This matters most for a server written solely for file checks (beta). Such a server still has to return an allow or deny verdict for prompts. If it leaves the recovery prompt unanswered, the breaker stays tripped until someone turns **Enforce verdicts** back on. Add a prompt handler even when uploads are all that you plan to screen.